`code`, `state` and `iss` are the query parameters that `auth.claude.com` adds when it redirects the browser to an app's `redirect_uri` after approval in Claude Platform OAuth (beta). The `code` is the authorization code to exchange at the token endpoint. The app must confirm that `state` equals the value it sent. It must also confirm that `iss` is present and equals `https://identity.anthropic.com/users`, an address on a different host from the OAuth endpoints.